A postdoc in a microbiology lab has been picking up tips about AI from hallway conversations and wants something more organized, but she can spare only a few afternoons. Claude Academy offers a course built for her: AI Fluency for Scientists, currently in beta. It is a structured program that teaches scientists how to approach their work in an AI-fluent way. The course has 40 lessons and takes about 3 hours in total, so she can estimate the time before she commits to it. One detail matters if she hoped to add a credential to her CV: AI Fluency for Scientists offers no completion badge. What she takes from the 3 hours is the working method that the 40 lessons teach.